Runlayer Agents, a feature of the Claude-powered Runlayer platform for AI security and enablement, lets a user equip and deploy each agent that they build. An agent can be given connectors, skills and subagents. It can be set to run on a schedule or on an event trigger. According to Runlayer's Claude Marketplace listing, turning the agent on in Slack takes one click.